A film festival's scheduling assistant juggles screens, run times and guest arrivals, and its developer wants it to work harder on the puzzle. So far the configuration contains just a model name, and he cannot see where a tuning option would go.

In Claude Managed Agents, an agent's `model` field accepts either a bare model ID string or an object. The object has `id` plus three optional keys: `speed`, `effort` and `inference_geo`.

```json
{
  "name": "Festival scheduler",
  "model": {"id": "claude-opus-5-6", "effort": "high"}
}
```

`effort` takes `low`, `medium`, `high`, `xhigh` or `max`. `speed` selects fast mode on a model that has it, as in `{"id": "claude-opus-5-5", "speed": "fast"}`. `inference_geo` pins the geography serving model requests to `"us"` or `"global"`. It is always nested inside `model`, and it returns a 400 on a model that doesn't support pinning.